**Three top-level fields in a role permissions response**

An array, a boolean and a string make up the top level of the sample JSON that the Claude Compliance API reference shows for a role's permissions. The array of permission objects is named `data`, the boolean is named `has_more`, and the token string is named `next_page`.

```json
{
  "data": [
    {
      "action": "claude_code",
      "resource_id": "a1b2c3d4-e5f6-4789-a012-3456789abcde",
      "resource_type": "organization"
    }
  ],
  "has_more": true,
  "next_page": "cGFnZV90b2tlbl9leGFtcGxlXzE3MzQ1Njc4OTA="
}
```

That body is the example 200 response of the List Compliance Role Permissions endpoint.